**injectJavaScriptFunction()**

`injectJavaScriptFunction()` is the Kotlin function that injects the native bridge in the Android virtual-agent example of the Zoom plugin, part of Anthropic's knowledge-work-plugins repository. The native bridge is the object through which page JavaScript calls Android methods. The function builds a string beginning with `javascript:` and runs it with `webView.loadUrl(js)`. That script waits for the `zoomCampaignSdk:ready` window event, then assigns `window.zoomCampaignSdk.native` only if `window.zoomCampaignSdk` exists.

```kotlin
private fun injectJavaScriptFunction() {
    val js = """
        javascript: window.addEventListener('zoomCampaignSdk:ready', () => {
            if (window.zoomCampaignSdk) {
                window.zoomCampaignSdk.native = {
                    exitHandler: { handle: function() { AndroidExit.handleExit(); } },
                    commonHandler: { handle: function(e) { AndroidCommon.handleCommon(JSON.stringify(e)); } }
                };
            }
        });
    """.trimIndent()
    webView.loadUrl(js)
}
```